**Q: Tissue clearing shows up twice in the Intuition Pumps framework. Why?**

Tissue clearing illustrates both dimensions of the Measurement pillar in that framework, which belongs to the scientific-problem-selection skill of the Bio-Research plugin in Anthropic's knowledge-work-plugins repository. Measurement Logic means novel applications of existing measurement tools, and its example is using tissue clearing to study liver fibrosis. Measurement Technology means new measurement capabilities, and its examples are developing tissue-clearing techniques and super-resolution microscopy. Creating the clearing method is therefore a Technology advance, whereas taking a clearing method that already exists and applying it to a new question, such as liver fibrosis, is a Logic advance.